About 84% less per passed attempt, with the share of attempts passed climbing from 62% to 93%, is what one upgrade in the Haiku family delivered on a Claude Managed Agents task set. These figures rest on a single run per model. The older model was Claude Haiku 4.5, as served, and the newer one was Claude Haiku 5.5 with effort, the setting for how much thinking, tool calling, and self-verification it does, at `medium`.